Enrollment is tight at a hospital running an asthma trial. When a participant goes silent, the site manager is tempted to mark her as having quit and enroll someone new in her place.

The clinical-trial-protocol skill in Anthropic's anthropics/healthcare repository, which drafts preliminary trial protocols, warns against both moves in its "Do Not" list for subsection 7.3. First, a participant should not be considered withdrawn without documented contact attempts. Withdrawal is an active refusal, while someone who cannot be reached may instead be lost to follow-up (LTFU). Second, LTFU participants should not be replaced unless the protocol specifies replacement.

Under a protocol drafted with these rules, the site records its attempts to reach the woman, at least 3 by different methods over at least 2-4 weeks, and enrolls a substitute only if the protocol specifies it.